Before updating a Claude workspace's limits, a script has to find out how to name the target group. Listing the workspace's rate limits with `include_inherited=true` returns the groups that can be set, including those not yet overridden, and each entry carries the needed ID. Organization-level entries hold the same kind of value in their `id` field. That string, for instance `rlt_01NwFawrTvAijwqn8AjKVBPS`, is the `rate_limit_id` in `POST /v1/organizations/workspaces/{workspace_id}/rate_limits/{rate_limit_id}`, a Rate Limits API call that uses Admin API credentials and is unavailable on Claude Platform on AWS.